Verifying findings, deciding what matters most and approving each fix are three tasks that Anthropic says require people who know their systems. Anthropic set out this division of work on November 30, 2026, as it brought version 5.2 of its cybersecurity model to AWS GovCloud (US). Finding vulnerabilities and drafting fixes are what it says that model, Claude Mythos, can do.